**What happened to `disableDefaultPlugins` in Claude Desktop?**

*Our old Claude Desktop profile sets `disableDefaultPlugins`. Does it still keep the default plugin marketplaces out?*

It does nothing now. Claude Desktop v1.18286.0, released on 2026-07-02, removed the `disableDefaultPlugins` configuration key because it no longer had an effect. The type of deployment decides the outcome. Third-party deployments always skip the default plugin marketplaces, and standard deployments always include them.

If you run a third-party deployment, the default marketplaces are already left out without the key. On a standard deployment they are included, and setting `disableDefaultPlugins` will not exclude them. In either case you can drop the entry from your profile, since v1.18286.0 took it out of the configuration.